**The last two stages of a measured latency search**

A measured latency search weighs many latency changes for a Claude API workload on an eval. After it picks its two results, the fastest eligible setup at no more than today's cost per task and the fastest within the cost limit, it has two stages left. First, every kept change is taken out once, which reveals that change's share. Second, the results are run again in a fresh full pass over the eval, and the numbers from that pass are the ones that go in the report.